**Keeping some Claude API tools always on and deferring the rest**

An agent can keep a few tools always on while its other tool definitions sit behind tool search. The Claude Cookbook notebook "Cost Optimization on the Claude API," published August 9, 2026, builds such a tools list in Python. The tool search definition (`tool_search`) leads the list, tools from `TOOLS` whose names appear in `always_on` pass through untouched, and each remaining tool is copied with one extra field, `"defer_loading": True`:

```python
tools = [tool_search] + [
    ({**t, "defer_loading": True} if t["name"] not in always_on else t) for t in TOOLS
]
```